An engineer on a school-district data team left her tool's explanatory text blank, reasoning that the name says enough. Now the assistant discovers what the tool cannot do only by trying and failing.

Running the tool through the Claude Cookbook "Tool evaluation" notebook (September 10, 2025; Python, Anthropic SDK) surfaces this kind of gap, because its system prompt asks the agent to comment on whether descriptions accurately describe what a tool does. In the sample report, the agent (loop set to `claude-sonnet-4-6`) noted on the standard deviation task that the calculator tool lacked a description of its capabilities and limitations. It added that knowing in advance that `sum()`, `std()`, `round()`, `int()` and math library functions were unsupported would have been helpful.

Her fix follows from that feedback: write a tool description stating both what the tool can do and which functions it does not support.